Two colleagues at a travel startup disagree. A planned practice contradicts a sentence in the privacy policy; the designer says to rewrite the sentence, and the lawyer says to change the plan.

The policy-monitor skill of the privacy-legal plugin (GitHub repository anthropics/claude-for-legal) addresses this in the "What conflicts" part of its direct query output, produced when a user describes a proposed practice. Each conflict has three fields: "Current policy says", with a quote; "Proposed practice does", with what conflicts; and "Resolution". The resolution states which one needs to change and why. According to the skill, usually the practice adjusts to match the policy, or the policy gets updated to a defensible new position.

They run `/privacy-legal:policy-monitor` with a description of the plan and read the resolution together. The skill doesn't update the policy itself, so the lawyer reviews and decides.